**`CompileError: WebAssembly.instantiate()` in the Zoom Meeting SDK for Web**

The following error is a Content Security Policy (CSP) problem that can appear when using the Zoom Meeting SDK for Web:

```
CompileError: WebAssembly.instantiate(): Refused to compile...
```

The fix is to edit the policy's `script-src` directive and add `'unsafe-eval'`. Where the browser supports it, `'wasm-unsafe-eval'` can be added instead. This remedy is given in the browser support reference of the Zoom plugin, a partner-built Claude plugin for planning, building and debugging Zoom integrations.